The three-way commit choice is offered at the end of `/claude-api hillclimb` when the eval and flow directory aren't already committed. Its options match those offered after building the eval: commit the eval, commit the eval plus transcripts, or don't commit. File and size counts are refreshed first, since there are now multiple rounds. Committing the eval is recommended, because the Claude-powered app can then be re-baselined on the next model without rebuilding the eval.